At a construction firm on Slack Enterprise Grid, Noor linked only the finance workspace to the firm's Claude organization. She now wants employees from every workspace to be able to message Claude one-to-one.

With Claude Tag, Claude answers a one-to-one direct message according to the pairing of the sender's home workspace, a pairing being the link between Slack and a Claude organization. Noor used the `workspace_` code, which pairs a single workspace. Only the Grid-wide pairing covers direct messages from every workspace in the Grid. To get it, a Slack Org Owner or Org Admin sends `@Claude connect`, with no other text, in a channel of any Grid workspace. An Owner in the Claude organization then pastes the reply's `enterprise_` code through **Connect new** on the **Slack** page, leaving finance connected.